**Q: I run training for our Claude Enterprise org. Can I pull a list of who has finished the Claude Academy courses programmatically?**

You can, through the Admin API. Claude Enterprise organizations can use it to read Claude Academy enrollments, which show which members took which courses and who completed them. This capability was announced on December 21, 2026.

The endpoint takes an Enterprise Admin API key that has the `read:academy` scope, so confirm that your key carries that scope before building a report on it. One restriction applies: organizations with HIPAA readiness enabled can't use this endpoint.